While reviewing a colleague's work, an engineer at a public library system prints the details of a freshly made root intended for connecting Claude to the catalog-hold tools. The output shows `CA:TRUE`, but the word "critical" is missing beside it.

This matters for an MCP tunnel in Claude Enterprise. A certificate authority (CA) certificate that you bring must carry three extensions in a specific form:

- `BasicConstraints` is `CA:TRUE` and is marked critical.
- `KeyUsage` includes `keyCertSign`.
- `SubjectKeyIdentifier` is present.

The colleague's root has the right `BasicConstraints` value without the critical marking, so it needs to be reissued. The reviewer should confirm the other two extensions at the same time. `SubjectKeyIdentifier` has a further role: a server certificate that the library issues must have an `AuthorityKeyIdentifier` that matches it.